The create-viz skill's matplotlib template, in the Data Analyst plugin of Anthropic's knowledge-work-plugins repository, ends by removing chart junk and saving the figure. It hides the top and right spines, the border lines of the plot area, then tightens the layout and writes a PNG at 150 dpi. Here `plt` is `matplotlib.pyplot` and `ax` is the axes object from `plt.subplots`.

```python
ax.spines['top'].set_visible(False)
ax.spines['right'].set_visible(False)

plt.tight_layout()
plt.savefig('chart_name.png', dpi=150, bbox_inches='tight')
```